**Before and after: a session call that grew with its prototype**

A developer's prototype on Claude Managed Agents (beta, header `managed-agents-2026-04-01`) began with the smallest possible session, an agent instance in an environment, created with the Python SDK:

```python
session = client.beta.sessions.create(
    agent=agent.id,
    environment_id=environment.id,
)
```

Three needs appeared as the prototype became a chat assistant. Its MCP tools required authentication. Users wanted replies while long tool calls were still running. The team also wanted a $1.25 ceiling on each conversation. The revised call adds one argument for each:

```python
session = client.beta.sessions.create(
    agent=agent.id,
    environment_id=environment.id,
    vault_ids=[vault.id],
    async_tools={"type": "enabled"},
    budget={
        "type": "limit",
        "max_list_cost": {"amount": "125", "currency": "USD"},
    },
)
print(session.id, session.budget.max_list_cost.amount)
```

The line `vault_ids=[vault.id]` attaches a vault, created earlier, that stores the OAuth credentials. It is a list, and it sits next to the agent and environment IDs.

With `async_tools` set to `{"type": "enabled"}`, the agent can carry on working and answer messages while its tool calls run. Async tools change how the client answers tool calls, so the developer read up on that behavior and revisited the tool-handling code before shipping. Java and PHP name the field `asyncTools`, and C# and Go name it `AsyncTools`.

The closing `print` writes an ID such as `sesn_01...` and then `125`. That number is cents, so the log line describes a $1.25 cap on the session's cost at public list rates.

Both samples may need changes on Amazon Bedrock.